Sending a bearer token, as in `Authorization: Bearer {TOKEN}`, is the last of three steps when access to Claude in Microsoft Foundry is governed by Azure role-based access control (RBAC) and tied to an organization's own identity management. Before that step, the method has to be turned on for the Foundry resource, and an access token has to be obtained from the identity service. This approach is Microsoft Entra ID authentication.